A developer is moving a research task from a notebook into a nightly Python job that saves answers to a database. The formatted card that looked good in Jupyter has no use there, and he only needs the words.

He is calling `send_query()`, the entry point of the Claude Cookbook's `research_agent/agent.py` module, which wraps a Claude Agent SDK research agent. Its `display_result` parameter controls the presentation. The default is `True`, which renders a styled HTML card in Jupyter notebooks. Setting it to `False` returns just the text result for programmatic use:

```python
from research_agent.agent import send_query

result = await send_query(
    "What is Anthropic? Only do one websearch and be concise",
    display_result=False,
)
```

Back in the notebook, he can omit the parameter altogether and the HTML card appears again.